While reviewing a teammate's script that fetches one access role, Tomás notices that it sends no version header. He wonders whether the call is incomplete and, if he adds the header, what a valid-looking value would be.

The script calls Get RBAC Role, the beta Claude API endpoint at `GET /v1/organizations/rbac_roles/{rbac_role_id}` that retrieves one role-based access control (RBAC) role. On this endpoint, `anthropic-version` is an optional string header, so his teammate's request is not missing a required version header. If Tomás prefers to state the version explicitly, Anthropic's example request sends `2026-10-21`:

```bash
curl https://api.anthropic.com/v1/organizations/rbac_roles/$RBAC_ROLE_ID \
    -H 'anthropic-version: 2026-10-21' \
    -H "Authorization: Bearer $ANTHROPIC_API_KEY"
```

With or without that header, the RBAC Roles API works only for Claude Enterprise organizations.